When a Claude Code session is filling up and the cause is unclear, a built-in command can point to the likely sources. Since version 2.1.74 (March 12, 2026), it has flagged context-heavy tools and bloated memory, raised capacity warnings, and offered specific tips for optimizing. Those actionable suggestions were added to the slash command `/context`.